**Parsing Claude for Government audit events**

A parser for Claude for Government audit events has to tolerate variation. Timestamps in `created_at` may have no fractional seconds or as many as six decimal places, and extra fields depend on the event type, for instance a user's new role or a new key's name. Common fields include `id`, `type` (such as `user.signed_in`), `organization_id`, `organization_uuid` and `actor`. The events sit in the `data` array, beside `has_more` and the paging cursors `first_id` and `last_id`. Together these make up the JSON envelope that the Compliance API returns.